Marcus inherited a customer from a colleague who changed teams. The customer writes, "You promised this by now," and Marcus has no idea what was promised or what engineering said internally.

The research step of the /draft-response skill, in Anthropic's customer-support plugin (anthropics/knowledge-work-plugins), tells Claude to gather background from available sources, which the skill names with placeholders beginning `~~`. From `~~email` it looks for previous correspondence on the topic, commitments or timelines already shared, and the tone and style of the thread. From `~~chat` it gathers internal discussions, guidance from product, engineering or leadership, and how similar situations were handled. From `~~knowledge base` it draws official documentation or help articles, product roadmap information if shareable, and policy or process documentation. For Marcus, the email source is where an earlier promised timeline would turn up.